Other bots' Slack posts and messages from other Claude sessions can enter a Claude Tag session at moments when no person is taking a turn. The Compliance API remote session endpoints (Claude Enterprise only) return most of this traffic with `role` set to `user`. To learn the route by which one of these messages came in, and who sent it if that was recorded, read the message's `delivery` object.